**Auto-update for a synced plugin repo in Claude: possible?**

Yes. In a Claude Team or Enterprise organization, go to **Marketplaces** in **Organization settings**, select the marketplace (the repository your plugins sync from), and look in the **Sync** section of its page for **Sync automatically**. With that setting on, a push to the repository's default branch starts a sync.

Two conditions matter. The repository needs a webhook, since **Sync automatically** requires one. The trigger is also specifically a push to the default branch, not a timer, because Claude doesn't sync marketplaces on a schedule. Any time you want a sync without pushing, select **Re-sync** on the same page, or **Check for updates** if the button carries that label.